A retired engineer helping his daughter with her bakery's paperwork likes to know how things are put together. Reading about an assistant that works through a person's apps from the cloud, he asks a mechanical question: when it signs in to something, or when she approves a step, where does that actually happen?

For Claude Duet, the proactive agent that Anthropic offers as a research preview, Anthropic's answer is the user's own cloud computer. Claude Duet does its work on a computer in the cloud, using apps that the user connects. Anthropic says that three things run in the user's own cloud computer: approvals, logins and safety checks. The reason it gives is so that sensitive details stay private. An approval comes up when Claude Duet asks before a sensitive operation, like sending a message or paying.